A payroll clerk's timesheet agent on `claude-sonnet-5` fills fields in sequence, stays within approved sites and asks before submitting. Its developer wants browser actions to begin while Claude is still responding, but fears they will skip approval or race each other.

Early start in the tool runner of the Claude Python and TypeScript SDKs (`run_tools_eagerly=True` with `stream=True`; `runToolsEagerly: true` with `stream: true` in TypeScript) alters only when a browser or computer toolset call (beta) can begin. The SDK still calls the URL policy, the file policy and the `confirm` callable before a call runs, though `confirm` may now fire mid-stream, so the approval prompt should be ready for that. Calls run one at a time, in the order Claude wrote them. A failure still stops that toolset's remaining calls in the turn.

A started call can't be undone, even if the response is later cut off.